Priya maintains an invoicing service that calls the Claude API in a dozen files. Her team lead asked her to move the service to the API version dated October 21, 2026, and she started a checklist so that she could edit each call by hand.

Claude Code has a command for this job. Version 2.1.307, released on October 21, 2026, added `api-version` to the `/claude-api` skill, and the command moves Claude API code to API version `2026-10-21`. Priya first checks that her installation is 2.1.307 or later:

```
claude --version
```

She then starts Claude Code in the invoicing project and types:

```
/claude-api api-version
```

The target version of this command is `2026-10-21`, the one her lead asked for.